**Workspace membership on Claude Platform through an API**

*I always thought workspace setup on Claude Platform was click-only. A contractor joins our team next week. Can a script handle their workspace access?*

A script can do it. Claude Platform lets you manage workspace members via API, and the workspaces themselves can be created, listed and archived via API as well. For your case, the script could list the existing workspaces to find the right one, or create a new one for the contractor's project, and then manage its members. When the project ends, that workspace can be archived by API too. Both the workspace operations and member management are documented at `https://platform.claude.com/docs/en/manage-claude/workspaces.md`.